**Planning a Managed Agents build on Claude Mythos 5.1, and AWS is our default. Will preserved thinking be there?**

No AWS route lists that combination. Preserved thinking determines which thinking blocks from earlier turns the model can use. For Claude Mythos 5.1 and Claude Mythos 5.2 in Managed Agents, it is listed in two places only: the Claude API and Claude Models on Google Cloud (Anthropic managed).

Claude Platform on AWS lists preserved thinking for Managed Agents, but its seven models exclude both Mythos versions. Amazon Bedrock (bedrock-runtime) includes both Mythos versions, but only for the Messages API.